**Claude Desktop on 3P: model lists for users in several groups**

Claude Desktop on 3P, which is Claude Desktop on a cloud provider, resolves overlapping group policies by rank. A user who belongs to several groups gets the model list from the highest-ranked of their policies that sets one. Lists from different policies aren't combined. This list determines what the user can pick in the app, while hard limits on model access need to be set at the cloud provider.